**Telling a Java client where to send Claude API requests and how to authenticate**

Requests from the Anthropic Java SDK go to `"https://api.anthropic.com"` unless you change the address, which you do with the `ANTHROPIC_BASE_URL` environment variable, the `anthropic.baseUrl` system property or the `baseUrl()` builder method. An API key has no default and comes from `ANTHROPIC_API_KEY`, `anthropic.apiKey` or `apiKey()`. An access token, also without a default, is supplied through `ANTHROPIC_AUTH_TOKEN`, `anthropic.authToken` or `authToken()`. This client reads external settings and then sets the key in code:

```java
import com.anthropic.client.AnthropicClient;
import com.anthropic.client.okhttp.AnthropicOkHttpClient;

AnthropicClient client = AnthropicOkHttpClient.builder()
    .fromEnv()
    .apiKey("my-anthropic-api-key")
    .build();
```